**`MCP-Protocol-Version` checks by intermediaries**

The `MCP-Protocol-Version` header tells a policy-enforcing intermediary whether mirrored headers can be trusted. Under SEP-2243, a Model Context Protocol proposal created 2026-02-04 for the Streamable HTTP transport, an intermediary that enforces policy from mirrored headers, such as routing or rate-limiting by tenant, SHOULD verify that this header names a version requiring header–body validation. When the version is older, or the header is missing, the intermediary SHOULD reject the request. SEP-2243 is Final and historical; the current MCP specification holds the authoritative text.